**What to record on `UserCustomToolResult` (Managed Agents, Rust SDK)**

`UserCustomToolResult(result)` can arrive on a Claude Managed Agents (beta) stream before the `AgentCustomToolUse` call that it answers. On this event a Rust loop drops `result.custom_tool_use_id` from its map of approved calls and adds the ID to a `HashSet`. A guarded arm, placed above the other custom tool handling, then ignores any call whose ID is in the set, so an answered call never runs.

```rust
// let mut closed = std::collections::HashSet::new();
// Event = BetaManagedAgentsStreamSessionEvents
Event::AgentCustomToolUse(call) if closed.contains(&call.id) => {}
Event::AgentCustomToolUse(call) => { /* handle by evaluated_permission */ }
Event::UserCustomToolResult(result) => {
    approved.remove(&result.custom_tool_use_id);
    closed.insert(result.custom_tool_use_id);
}
```